Handling each event once after a reconnect means remembering which IDs have already gone by. For a Claude Managed Agents session (beta), the Python SDK pattern opens a stream, lists the history inside that stream's block, and keeps the IDs. Every live event is tested for membership, dropped with `continue` if known, and recorded if new. The set that does this work is `seen_event_ids`.

```python
with client.beta.sessions.events.stream(session.id) as stream:
    history = client.beta.sessions.events.list(session.id)
    seen_event_ids = {past_event.id for past_event in history}
    for event in stream:
        if event.type == "event_start" or event.type == "event_delta":
            continue
        if event.id in seen_event_ids:
            continue
        seen_event_ids.add(event.id)
        if event.type == "session.status_idle":
            break
```